A startup founder notices that his form-filling agent takes one small action per turn, even when the next several steps are obvious, and the waiting and the bill both add up. He looks for a pattern that cuts the number of turns.

The computer-use-best-practices quickstart in Anthropic's anthropics/claude-quickstarts repository provides two batch tools, `computer_batch` and `browser_batch`. They let the model chain predictable actions in one turn. According to the README, batching can meaningfully reduce latency and cost, on the condition that the workload is one where the model can confidently plan several steps ahead. The demo also nudges the model toward batching: after a lone single-action call, it appends a reminder named `BATCH_REMINDER`.